**Q: I'm new to administering Slack for my company. How do I get the Claude app into our workspace?**

As a Slack admin, you install it in three steps:

1. Open the Claude app's listing in the Slack App Marketplace.
2. Select **Add to Slack**, then review the app and approve it for your organization.
3. Decide where it goes: deploy it org-wide, or only to specific workspaces.

Choosing specific workspaces doesn't lock you in, since the app can be added to more of them later. Installation is also the prerequisite for the Slack connector, the Team and Enterprise feature that lets Claude in claude.ai search Slack. Having Claude answer inside the workspace is a further step, which is setting up Claude Tag.